After a planning meeting, Hana, a product owner at a logistics company, has a page of notes: several new tasks to add, two existing ones to change, and the next cycle of work to set up. She wants to know whether an AI assistant can make those changes for her or only look things up.

Her team uses Zoho Sprints, and the Zoho Sprints MCP connector in the Claude marketplace is described as able to make changes. Its listing states: "With the required permissions, it can create, update, and manage sprints, work items, and project activities."

The condition at the start of that sentence matters for Hana. Adding her new work items, updating the existing ones and creating the sprint all depend on the connector having the required permissions, so she should confirm those are in place before asking.